**Why a refusal talks about a "reason"**

A member expecting to read about a comment may find that claude.ai refers to a "reason," and to an "accepted risk" where "attestation" would normally stand. The Security posture page swaps in these words when the refused save concerns an accepted risk and the control is either automatic or information-only. Mapping the words back to "comment" and "attestation" shows which comment-related refusal message is on screen.